Every crash report that a mobile studio's triage bot analyzes should carry a badge saying whether the stronger model actually contributed. The first attempt searched Claude's reply for apologetic phrases, which was unreliable.

The Messages API gives a structured signal. With the advisor tool (beta, header `advisor-tool-2026-03-01`), a faster executor model consults a higher-intelligence advisor model, and each call's outcome arrives in an `advisor_tool_result` block. A failed call looks like this:

```json
{
  "type": "advisor_tool_result",
  "tool_use_id": "srvtoolu_abc123",
  "content": {
    "type": "advisor_tool_result_error",
    "error_code": "overloaded"
  }
}
```

The outer `type` is the same for success and failure, so the test belongs one level down: `content.type` equal to `advisor_tool_result_error` means the call failed, and `error_code` says why. Successful calls have `advisor_result` or `advisor_redacted_result` there instead. The request itself still succeeds, so the badge logic must read the block.